`userPluginMarketplacesEnabled`, a third-party (3P) setting in Claude Desktop, became stricter in v2.16120.0 (2026-09-29). When it is `false`, plugin marketplaces that the organization did not provision are hidden, installs and updates from them are refused, and Code and Cowork sessions are told not to load their plugins. In earlier versions, `false` blocked only the adding of marketplaces.